A curriculum writer is adapting a lesson in which students order a series of events and then argue a claim about them. She is unsure whether the students' grade should decide the main support, and which of the two demands should get it. The social studies reference of Anthropic's `k12-lesson-differentiation` skill tells Claude to pick the primary scaffold by disciplinary thinking type, not grade level. When the thinking type spans categories, Claude picks the scaffold for the harder lift for below-level students. In her lesson, sequence would point to an annotated timeline or cause-effect chain organizer, and claim-based reasoning to a CER (Claim-Evidence-Reasoning) frame. If the argument is the harder lift for those students, the CER frame becomes the primary scaffold.